**`claudeAiImport.enabled` and `claudeAiImport.bannerBehavior` in Claude Desktop**

`claudeAiImport.enabled` and `claudeAiImport.bannerBehavior` are subfields that Claude Desktop v1.28929.0 (2026-08-11) added to its managed configuration. The boolean `enabled` turns history import on. It defaults to `false`, and the banner and import actions stay off until it is `true`. The enum `bannerBehavior` sets when the import banner appears, with the values `off` (the default), `detect`, and `show`.

```json
{
  "claudeAiImport": {
    "enabled": "<boolean>",
    "bannerBehavior": "<off|detect|show>"
  }
}
```